**The summary printed by `/heapdump`**

`/heapdump`, Claude Code's memory command, prints a summary in the conversation alongside the files it writes. The summary shows the process's total memory, how much is in the JS heap, and how much sits outside it. It lists any leak indicators, such as a high memory growth rate or an unusually high number of open handles. It also says whether most memory is in the JS heap, which the heap snapshot captures, or in native memory, which it doesn't.